Nobody types a tool name or a JSON schema when defining tools for the beta tool runner of the Claude API's Java SDK; both are derived. The name is the input class name in snake case, and the schema comes from the annotated fields. An addition tool whose definition reads `"name": "calculate_sum"`, gives `a` and `b` the type `number`, lists both as required, carries `"additionalProperties": false` and is marked `"strict": true` originates from this class, handed to `BetaRunnableTool.of`:

```java
@JsonClassDescription("Add two numbers together")
static class CalculateSum {
    @JsonPropertyDescription("First number")
    public double a;

    @JsonPropertyDescription("Second number")
    public double b;
}
```